A chargeback script at an online pharmacy-supply wholesaler bills each department for its share of Claude costs. The order desk, whose requests run under a Priority Tier commitment, makes the most calls yet comes out almost free.

The data is behaving as designed. In Claude Platform's beta Usage and Cost Analytics API, Priority Tier requests appear on `/v1/organizations/analytics/usage` with `service_tier: "priority"`, but they add zero token cost on `/v1/organizations/analytics/cost`. The commitment fee isn't in this data at all. The legacy reports split the same way: `cost_report` leaves out Priority Tier costs, unlike `usage_report/messages`.

To allocate fairly on a Console organization, the script can query `/usage` with `group_by[]=service_tier&group_by[]=workspace_id`, find each department's priority tokens, and divide the commitment fee, taken from outside this data, in proportion.